The sandbox container of a session, where the agent's tools run on the self-hosted Claude Managed Agents Docker Compose stack, is short-lived. It exits about a minute after a turn ends. The session itself outlasts it: the next message sent to that session starts a new container. A single session can therefore use several containers, one after another, over its life.